`power-bi-incremental-refresh` is a planning skill in the Power BI Skills - Automations.app plugin, which is listed in the Claude marketplace. The listing gives it three subjects, all for Power BI: incremental refresh policies, `RangeStart` and `RangeEnd` filters, and partition validation. The verb in its description is "plan", and it applies to each of the three.